Two professors who run different clinics at the same school compare notes, and one asks which level of oversight the AI tool recommends. The cold-start interview skill in Anthropic's legal-clinic plugin recommends none. Of its three supervision styles (formal review queue, configurable flags and lighter-touch) it says there is no right answer, since the choice depends on students' experience level, caseload and how the professor already runs supervision. The two clinics can reasonably choose differently.

A follow-up question depends on the choice. If a professor picks the formal queue or configurable flags, the skill also captures what should trigger a flag. It suggests possibilities to consider: court filings always, any deadline mention, or topics like domestic violence, immigration status or criminal exposure. That question is not asked for lighter-touch.